**Worked Example: Accounting for the CoinDesk Connector's 24 Tools**

The Claude marketplace listing for the CoinDesk Data & Indices Connector names 24 tools across spot markets, indices, futures, options and news. Sorting the names by the word after `fetch_` shows how the total is reached.

**Step 1: Count the spot tools.** Spot markets are those where assets trade for immediate delivery. Six names contain `spot`:

```
fetch_spot_instruments
fetch_spot_tick
fetch_spot_ohlcv
fetch_spot_orderbook
fetch_spot_trades
fetch_spot_toplist
```

The running total is 6.

**Step 2: Add the index tools.** Two names contain `index`, namely `fetch_index_tick` and `fetch_index_ohlcv`. The total rises to 8.

**Step 3: Add the news tool.** News has exactly one tool, `fetch_news`, which brings the total to 9.

**Step 4: Add the derivatives tools.** Nine names contain `futures` and six contain `options`. Together they contribute 15.

**Step 5: Check the sum.** Spot 6, index 2, news 1, futures 9 and options 6 add up to 24, matching the number of tools on the listing.

The tally also shows the relative size of each group in the CoinDesk connector for Claude. Futures form the largest family, spot and options tie at six each, the index pair comes next, and news is the smallest group with its one tool.